To move an OAuth-protected MCP (Model Context Protocol) server such as Sentry to connected status in Claude Code, you approve the connection on the service's own sign-in page in your browser. That page is opened from inside a Claude Code session, after the server has been added. Run this command:

```text
/mcp
```

Pick `sentry` (or your server's name) in the list and press Enter. The choice that launches the browser sign-in is `Authenticate`.